**I'm new to Claude skills and added a bunch from the directory just to try them. If I clear some out, are they gone for good?**

They aren't. A skill that you added from the skills directory in claude.ai or the Claude desktop app is simply taken off your list when you remove it. If you change your mind, you can add it back later by browsing the directory and selecting **Add** on the skill.

Take more care with skills you made or uploaded yourself, because removing one of those deletes it, and the people you shared it with lose it too.